A platform engineer routes all of her company's Claude Code traffic through an internal proxy by setting `ANTHROPIC_BASE_URL` to its address. Soon developers report that Remote Control has stopped working, although the proxy passes everything along.

Her proxy is an LLM gateway, a service that forwards Claude Code's requests to a model provider. Through a gateway, feature availability matches the underlying provider it forwards to, except for the features Claude Code itself turns off. Whenever `ANTHROPIC_BASE_URL` points at a host other than `api.anthropic.com`, Claude Code turns off features such as Remote Control, whatever the gateway forwards. No change to the forwarding rules brings it back.

Other features do depend on the gateway's behavior. Some, such as the Advisor, work only if the gateway forwards requests intact, so she should check that hers doesn't alter them. The Advisor is deprecated and turns off starting in January 2027.